What exactly did the check object to? A developer at a language-tutoring company needs to know, because the new version of her lesson-planning plugin was rejected and the teachers are waiting.

In Claude Platform's Plugins API, each scanned version has a `content_scan` object. When the content scan is `completed` with the result `fail`, the object's `reason` field gives the main concern. She should confirm the status first, since on an `errored` scan `reason` explains the error and names no concern.

Two routes follow. She can change the files to address the concern and store a new version. For an organization-owned plugin in a `manual` marketplace, that means uploading a version, and members can lose the plugin after the upload if it is not pinned. Alternatively, the concern can be accepted by allowing the failed scan in claude.ai.